Mei added a logging hook and a list of permitted webhook addresses to her Claude Agent SDK application. Nothing fires, and the address list has no effect. She had placed both in the `managedSettings` option.

Claude Code ignores `hooks` when it arrives through the Agent SDK's `managedSettings` option, and it ignores `allowedHttpHookUrls` or `httpHookAllowedEnvVars` there when they contain entries. Mei should move those keys to the SDK `settings` option.

One key in her configuration can stay where it is: `disableSkillShellExecution: true` takes effect in `managedSettings`. Passing these keys in `managedSettings` requires Claude Code v2.1.309 or later, or TypeScript Agent SDK v0.3.309 or later. On machines where an administrator deploys managed settings, Claude Code can ignore everything in `managedSettings` unless the administrator lets an embedding host add policy.